Priya runs finance at a mid-sized manufacturer and spends much of her quarter in spreadsheets. She wants help building valuation and forecasting workbooks, and she wants the work to happen in Excel, where her team already lives.

The Claude marketplace lists a plugin for this called Model Builder, at claude.com/marketplace/plugins/model-builder. Its one-line description reads "DCF, LBO, 3-statement, comps - live in Excel". Those are four kinds of financial model: DCF (discounted cash flow), LBO (leveraged buyout), the 3-statement model that covers the income statement, balance sheet and cash flow statement, and comps, meaning comparable company analyses. Model Builder builds these models live in Excel. To get it, Priya opens the Model Builder page in the marketplace and uses its "Add to Claude" link.